An engineering manager has a small team and a short deadline, and she needs a realistic sense of how long it took someone else to wire a language model into a live product. Juan Olloniego, Head of Engineering at BrainLogic, gave his team's answer in Anthropic's case study on Zapia, the company's AI assistant for Latin American consumers. "Integrating Claude into our platform was quick, required minimal prompt engineering and had high-quality outputs," he said. Prompt engineering is the work of adjusting the instructions given to the model. On timing, Olloniego was specific: "It took us a couple of days plus testing. So it worked out of the box." This is BrainLogic's account of its own integration.